A support manager who reviews her agents' findings is tired of write-ups that bury the conclusion in the last paragraph. She wants every one laid out the same way.

The customer-research skill in Anthropic's customer-support plugin has Claude compile results into a structured research brief with a fixed template:

```
## Research: [Question/Topic]
### Answer
**Confidence:** [High / Medium / Low]
### Key Findings
### Context & Nuance
### Sources
### Gaps & Unknowns
### Recommended Next Steps
```

The Answer is clear and direct and leads with the bottom line. The Confidence rating comes with an explanation of what drives it. Key Findings are grouped by where they came from, Context & Nuance holds caveats and edge cases, and Sources lists each item with what it contributed. She can read the answer and its confidence first, then check the support below.